**Q: We often don't have the purchase order or lot number on hand. My understanding is that claude-for-manufacturing's supplier-caused flag doesn't strictly require those, only the part and supplier. Correct?**

That is correct, with one condition about revisions. The contract requires `part_number`/`part_number_verbatim`, `supplier_id`/`supplier_id_verbatim` and `supplier_name`. It marks `lot_number` (the implicated material lot), `purchase_order` (the PO the lot arrived on) and `qty_affected` as "Degrades" instead of required. If you give `qty_affected`, then `uom`, its unit of measure, is required with it. `received_at` is optional. The condition concerns `part_revision`, which is nullable but required for sourcing. The consuming skill, `supplier-quote-request`, hard stops on a revision mismatch between the document library and the ERP item master, so a flag with no revision blocks.